**Q: Why does the supplier escape chain in Claude for Manufacturing stop and ask for a person after root cause?**

That pause is Gate 1 of the supplier-escape-to-alternate-source chain in Anthropic's Claude for Manufacturing plugin. It sits after step 2, where `root-cause-capa` establishes that the supplier rather than the process caused the defect. The gate requires a named human owner for that supplier-caused determination before it acts. The skill's stated reason is that the determination is a commercially significant claim, on two counts: it says a named vendor caused a defect, and it starts a search for an alternate source. Gate 1 is the first of the chain's two approval gates; the second keeps anything from reaching a supplier unreleased.